An engineer at a conference-room hardware startup has his Windows app signing in to Zoom successfully and asks what comes next to get it into an actual call. According to the Windows Meeting SDK authentication guide in the Zoom plugin for Claude (anthropics/knowledge-work-plugins), joining after authentication takes four steps: create the meeting service, register a listener, prepare the join parameters, and join. The `IMeetingService` interface comes from `meeting_service_interface.h`, and the listener is a class implementing `IMeetingServiceEvent`, called `MyMeetingListener` in the guide.

```cpp
#include <meeting_service_interface.h>

SDKError err = CreateMeetingService(&g_meetingService);
if (err != SDKERR_SUCCESS || !g_meetingService) return false;

g_meetingService->SetEvent(new MyMeetingListener());

JoinParam joinParam;
// fill in joinParam

err = g_meetingService->Join(joinParam);
if (err != SDKERR_SUCCESS) return false;
```

Both `CreateMeetingService` and `Join` return an `SDKError`, and the example compares each result with `SDKERR_SUCCESS` so that a failure stops the sequence early.